Passing `passthrough` as the `access_type` of a new Claude API user profile (Anthropic's record for one of your end customers) declares that the customer is a company buying API access from you. It isn't the default, so the create call has to include it. In the Anthropic Python SDK:

```python
import anthropic

client = anthropic.Anthropic()

profile = client.user_profiles.create(
    access_type="passthrough",
    external_user_details={"reference_id": "cust-8f2a1c", "country": "US"},
)

print(profile.id)
```

The new ID is in `profile.id`. Dropping the `access_type` argument produces an `application` user profile instead.